**Worked Example: A Staged Deployment of Claude Desktop**

Suppose that a company uses Claude Desktop through Google Cloud, manages its devices with Intune, and has an engineering group and several non-technical teams. The same approach applies on AWS and Microsoft Foundry, under the controls that Anthropic announced on June 22, 2026.

**Matching surfaces to teams.** The administrator starts from Anthropic's description of the app's three surfaces. The non-technical teams want quick answers and help thinking through problems, which is the purpose of chat. They also have tasks that they would rather hand off, and those go to Claude Cowork. There, according to Anthropic, Claude does research across approved sources, works with the files already on the device, and builds the deliverable, surfacing results when the work is finished. The engineers want agentic coding without living in a terminal, so Claude Code suits them.

**Setting access.** Each surface has its own policy key, the setting that determines who gets it and when. The administrator gives chat and Claude Cowork to the non-technical teams and Claude Code to engineering. The company's hard-deny rules apply across every tab.

**Distributing the settings.** The administrator exports policy templates from the setup UI and pushes them through Intune. GPO and Jamf are the other two channels that Anthropic names, and an offline installer exists for air-gapped environments.

**Expanding later.** As teams adopt each surface, the administrator broadens access through the same keys.